Visitors at a hospital cafeteria kiosk tap a flag to choose their language, then type short queries such as "pizza?" or "wifi". The app stores the choice for its button labels but never passes it to Claude, which has only those few words to go on.

When users pick a language at runtime, the application should interpolate that choice into the system prompt rather than rely on Claude to infer it from the user's message. In the Python SDK:

```python
import anthropic

client = anthropic.Anthropic()
chosen_language = "Arabic"  # from the kiosk selection

message = client.messages.create(
    model="claude-opus-5-6",
    max_tokens=1024,
    system=f"Always respond in {chosen_language}, regardless of the language the user writes in.",
    messages=[{"role": "user", "content": "pizza?"}],
)
```

The system prompt keeps the selected language stable across every turn of the visitor's conversation with Claude Opus 5.6.